Dana runs a four-chair hair salon and once told her assistant that she wants reports in a particular format. After checking whether she can cover Friday's wages, she wonders whether the summary will arrive that way or as a raw text file she never opens.

The plan-payroll skill, part of Anthropic's Small Business plugin in the GitHub repository anthropics/knowledge-work-plugins, settles this. Its last stage, Step 4, is a recap of the cash verdict, the reminders sent, the projected position and the staged run. The skill tells Claude to deliver that recap in the owner's stored format, which it reads from the `Output preference` entry in the `## Business context` block. The rule comes from the plugin's shared style guide, `shared/artifact-style.md`. The skill says never to default to a markdown file, so Dana receives one only if markdown is her stored preference.